# Coralogix in Claude: an overview of the plugin

Coralogix is a plugin in the Claude marketplace, listed at claude.com/marketplace/plugins/coralogix. The listing sums up its purpose in one line: "Explore and debug your Coralogix observability data." The kinds of observability data it names are logs, metrics and traces, and the plugin brings them within Claude's reach.

According to the listing, the plugin enables Claude to work with that data so that a user can explore and debug issues through natural language. Three activities are named. The first is running queries. The second is inspecting incidents and alert details. The third is grounding answers in the data that the team already relies on.

The listing frames the benefit as a shift in where time goes: "Spend less time jumping between tools and more time understanding what your telemetry is telling you." This sentence is the listing's own claim about the plugin.

Not every tool in the plugin is named for telemetry. Four of them are for reading documentation and guidelines, and all four begin with `read_`:

- `read_dataprime_intro_docs_v1`
- `read_metrics_guidelines_v1`
- `read_rum_log_intro_docs_v1`
- `read_rum_sdk_docs_v1`

Three of these names contain `docs`, while `read_metrics_guidelines_v1` refers to guidelines for metrics. Two share the `read_rum_` prefix, one naming introductory log documentation and the other naming SDK documentation.